# Note to a new teammate: the one `tools` entry we never remove

Welcome to the video pipeline team. Our agent runs on `claude-opus-5-6` through the Claude Messages API, and its custom `render_clip` tool takes minutes. We use async tools for it: our loop answers the call right away with a `tool_result` whose `status` is `"running"` (a running result) and sends the outcome afterwards (a late result). Async tools need Claude Opus 4.8 or a newer model. We wrote the loop ourselves, because the SDK's tool runner doesn't support them.

You'll find this entry, the wait tool, in our `tools` array:

```json
{ "type": "wait_20261101", "name": "wait", "max_wait_seconds": 600 }
```

The `600` caps one wait at 10 minutes and could be omitted. The `type` and the `name` are fixed values.

**We send it from request one.** It is there before any render starts and on every later request that sends `tools`. Adding it mid-conversation would alter `tools`, which invalidates the prompt cache and can affect earlier thinking blocks.

**We keep it after the renders finish.** The requirement depends on what `messages` contains. As long as the history holds a running result or a late result, the request needs an entry for the wait tool, even if every call ended long ago.

**Our dispatcher always handles `wait`.** Declaring the tool means that Claude can call it in any response, including one where no render is in progress. Please don't place the `wait` branch behind a check for active jobs. The call arrives as a normal `tool_use` block with a `stop_reason` of `tool_use`, and our application has to answer it.